While reviewing a junior colleague's pull request for a Mac tutoring app, a team lead notices that the code enters the video session and only afterward finishes its setup. He wants a reference to compare it against.

The macOS Video SDK session join example in the Zoom plugin for Claude puts two setup steps ahead of the join. It initializes the SDK, assigns the current object as the SDK's delegate, and then joins:

```swift
try videoSDK.initialize(with: initParams)
videoSDK.delegate = self

try videoSDK.joinSession(
  sessionName: sessionName,
  userName: userName,
  token: token
)
```

Initialization takes `initParams`, and both it and the join call are marked with `try`. The join takes three arguments: the session name, the user name, and the video token fetched earlier in the function. To match the example, the colleague would move the initialization and delegate lines above `joinSession`.